A records coordinator at an architecture practice knows that tagging there is patchy: some old Word files have no tag, and a few have the wrong one. Her company has told Claude to stay out of tagged Microsoft 365 content, and she asks whether those files are covered.

They may not be. Claude's sensitivity label blocking, announced on November 18, 2026 as a public beta for Enterprise plans, relies on the Microsoft Purview sensitivity labels that Microsoft and the document report. Content that is unlabeled or mislabeled may therefore not be blocked. Anthropic calls the feature best-effort and says it supplements, and does not replace, an organization's own data protection controls. For her practice, that means the existing controls stay in place alongside the block, and a file can't be counted on to be blocked unless it carries a label that the organization picked.